`worktree.sparsePaths` is a setting added in Claude Code 2.1.76 for using `claude --worktree` in large monorepos. It checks out only the directories that are needed, using git sparse-checkout. The release also updated `--plugin-dir` to accept only one path, in order to support subcommands, so multiple directories require repeating the flag:

```bash
claude --plugin-dir <path> --plugin-dir <path>
```